Marcus runs a shell script that asks Claude Code to draft release notes. His manager now wants to know what each run cost, and Marcus also needs a handle for finding that conversation afterwards. Plain printed text gives him neither.

A non-interactive run with structured output covers both needs. He invokes `claude -p` and sets `--output-format` to `json` or `stream-json`. The structured JSON that comes back holds the result, the session ID, usage, and cost of the run.

```bash
claude -p --output-format json "draft release notes" > run.json
jq -r '.result' run.json
```

The second line extracts the answer text, while `run.json` retains the session ID, usage, and cost for his report. This is the interface to pick when a script runs Claude once and captures what it produced. The session ID can later be passed to `claude -p --resume` for a follow-up prompt.